**Q: I'm a quality manager, and our 8Ds go to a customer in a format set by contract. My understanding is that Claude for Manufacturing won't put them in its own house style. Is that so?**

That is correct, and your situation is the example the plugin's artifact style guide gives. It says never to restyle a controlled document into the house look, the shared visual style used for the plugin's HTML pages. The controlled documents it lists are an NCR, an 8D, a quote, a supplier RFQ package and a trade study memo. Each has a plant-specific or customer-specific shape, which is captured during the `onboarding` skill, and each goes into the plant's own template. For an 8D sent against a contractual format, the guide says house styling "would be wrong, not nicer."